Reading only files confirmed as the prospect's, and passing along only what each output requires, are the two limits placed on Claude when it handles a new prospect's account documents. They apply on both routes to the files, searching connected tools and uploading in the chat, because the files are considered confidential either way. The rule is written into the prospect-intake skill of Claude for Financial Advisors, a plugin from Anthropic.